### Slow status line scripts in Claude Code

A slow status line script blocks the Claude Code status line from updating until the script completes. The status line is the bar at the bottom of the interface that displays what a configured shell script prints, so a delayed run leaves stale output on screen. Scripts should therefore be kept fast. They run frequently during active sessions, and commands such as `git status` can cause lag, which makes slow operations good candidates for caching.